A marketing strategist suspects there are connections among her customers' records that nobody has spotted. She asks whether any company working with such data has found them using AI.

Simon Data has, according to Anthropic's case study on Snowflake. Simon Data is a composable customer data platform (CDP) provider, and the case study says it used Claude to uncover previously hidden patterns and relationships in its data while maintaining strict governance standards. Jason Davis, CEO and Co-Founder of Simon Data, explained how: "Gaining access to Anthropic's industry-leading Claude 3.5 models within Snowflake Cortex AI empowers us to more quickly unlock value for our shared clients in a way that is secure and governed." He also called generative AI key to the company's ability to easily extract unknown or untapped value of customer data in Snowflake.